**One shared Go helper builds requests for several Claude models and never touches the thinking setting. Will they all act the same?**

They won't. In the Anthropic Go SDK, an unset `Thinking` field in `MessageNewParams` is read differently depending on the model:

- **Opus 4.7 and Opus 4.8:** leaving it unset meant no thinking at all.
- **Claude Opus 5:** thinking is on by default, so the request runs adaptive thinking, where Claude decides when and how much to reason.
- **Claude Opus 5.5, Claude Opus 5.6 and Claude Sonnet 5.6:** thinking is always on.

A helper that produced no reasoning on Opus 4.8 will therefore get thinking once the model string changes to `"claude-opus-5-6"`. To get reasoning on Opus 4.7 or 4.8 too, set `Thinking` to the adaptive variant explicitly.